After swapping serialization libraries, a brewery-scheduling agent on Claude Mythos 5.2 emits JSON that looks quite different: keys come out alphabetized, a tool field now appears explicitly at its default, and one turn is split into several messages. A hash of the raw history changes, and the developer's home-made alarm goes off.

Hashing is too strict for preserved thinking, the Claude API check of replayed `thinking` blocks against their conversation. `prefix_diff.py` compares consecutive captured requests and ignores what the API ignores. Its prefix comparison skips key order and the thinking blocks themselves. The script's header lists smaller ignored cases, among them a tool field left at its default and one turn split into several messages.

Thinking blocks are still watched elsewhere: the separate `CHAIN-BREAK` line fires if one is removed mid-sequence or they are reordered. Differences outside the ignored cases, such as interior whitespace, count.